**Q: srt-proxy refused my request, but the response says `Connection: keep-alive`. So I can send the next request on the same connection, right?**

No, that header is misleading here. After a refusal that srt-proxy (the standalone HTTP proxy of Anthropic's Sandbox Runtime) generates itself, it closes the client connection once the response is written, even though the response still carries `Connection: keep-alive`.

The signal to watch is `X-Deny-Reason`, the header that names why the request was refused. A client should not reuse a connection after a response that carries it. The connection may stay open after some refusals, such as `tunnel_required` and the refusals of a parent proxy (the upstream proxy set with `--parent-proxy`), but the advice to avoid reuse covers those too.